**Q: New to this. Users of my app paste lots of screenshots into long Claude conversations. What's the best way to keep image cost under control without losing the model's reasoning?**

Shrink each image when it first comes in, before any request carries it. On Claude models with preserved thinking, such as Claude Fable 5.2, the Claude API checks thinking blocks against everything sent earlier, so removing or altering an image later is an edit that costs the reasoning after it.

Downscaling at ingestion is the first choice among the ways to manage images. The aim is to make each one small enough that keeping all of them in the history is affordable. It is the only option that loses nothing: every image remains in the conversation, and no earlier message changes.